**Q: Can the Claude Platform Organization API tell me whether people actually run the plugins they install? And is there anything similar for artifacts?**

It has an analytics endpoint for each:

```
GET /v1/organizations/analytics/plugins
GET /v1/organizations/analytics/artifacts
```

Get Plugin Usage, on the `plugins` path, returns per-plugin usage for a given day and covers both installs and invocations, with pagination. For artifacts, Get Artifact Activity returns artifact-creation activity for a given day, broken out by MIME type, the standard label for a kind of content. The grouping therefore differs: plugin data is per plugin, while artifact data is split by MIME type.